**What the Claude Science plugin adds to usage counts**

The Claude Science plugin, which provides tools and skills that Claude can use in a chat, contributes to three Claude Science usage counts: active members, sessions, and skills. It doesn't feed the remaining counts. Those other figures, with messages as one example, reflect only the standalone Claude Science desktop app, which has closed.